Once the PostgreSQL database of a self-hosted Claude Managed Agents server has had a credentials encryption key, the server keeps needing one. The same requirement covers Docker Compose deployments, servers that set `git.allowed_hostnames`, and servers that store OAuth credentials with no secret manager. Kubernetes adds a separate rule: the Secret with the server's keys must carry `CMA_STORE__CREDENTIALS_ENCRYPTION_KEY`, and an empty entry satisfies that rule. The setting that otherwise allows a keyless start with plain-text credentials, and that can't lift these four requirements, is `store.allow_unencrypted_credentials`.